"I never got the email, so someone sent it again," a new research assistant tells the lab's systems manager. The manager wants to confirm where the second invitation to the lab's Claude organization went and what access it promised. In the Claude Compliance API, a repeated invitation appears in the activity feed as `org_user_invite_re_sent`, a separate type from the `org_user_invite_sent` activity for the original.

```
GET /v1/compliance/activities?activity_types[]=org_user_invite_re_sent
```

Each such activity can carry `invited_email`, the address the invite was re-sent to. It can also carry `invited_role` and `invited_seat_tier`, which give the role and the seat tier the invited user will receive on joining. These three fields are optional and may be null.